The general counsel of a regional coffee roaster wants a rival café to stop using a similar logo. She wants the letter taken seriously, yet she would talk if the owner called back. That middle course matches the measured enforcement posture in the cease-desist skill of the ip-legal plugin, part of Anthropic's claude-for-legal repository.

When `Default posture:` under `## Enforcement posture` in the practice profile is measured, the skill calls for a cease-and-desist letter that is firm but professional. It gives a standard deadline of 14–30 days, longer than the 7–14 days often used under the aggressive posture. Consequences are noted without theatrics, and the letter stays open to discussion if the recipient responds. She gets this calibration by running `/ip-legal:cease-desist --send` with measured as the profile default, or as an override in the matter's `matter.md`.